**How the in-sandbox worker authenticates on Vercel**

To serve a managed-agent session from inside a Vercel Sandbox, the worker needs a credential for the Anthropic API. In the Vercel self-hosted sandbox quickstart (anthropics/claude-quickstarts), that credential is a sessions token, scoped to one session and carried in the environment variable `ANTHROPIC_WORK_SECRET`. The token is decoded, an Anthropic client is constructed from it, and `handleItem()` from the TypeScript SDK's `EnvironmentWorker` is then called for the already claimed work item. The file responsible for these steps is `runner/runner.mjs`.